**Three size limits on the Claude API's beta IP allowlist, compared**

Three errors in the Claude API's beta IP Allowlist reference concern size, and all three carry HTTP status 400. They measure different things: the breadth of one range, the amount of change in one request, and the length of the whole list.

| Error code | What exceeded the limit | Detail fields besides `error_code` |
|---|---|---|
| `ip_allowlist_range_too_broad` | One range that the request adds | `ip_range`, `min_prefix_length` |
| `ip_allowlist_too_many_changes` | The additions and removals in one request | `added`, `removed`, `max_changes` |
| `ip_allowlist_too_many_ranges` | The list as a whole | `max_ranges` |

With `ip_allowlist_range_too_broad`, a range being added is broader than the API accepts. The string `ip_range` shows the offending range in normalized form, and the number `min_prefix_length` is the shortest prefix accepted for that range's IP version.

With `ip_allowlist_too_many_changes`, the request adds and removes more ranges than a single request can. The numbers `added` and `removed` count the ranges that the request adds and removes, and `max_changes` is the most changes one request can make. The remedy is to make the change over several requests.

With `ip_allowlist_too_many_ranges`, the list would grow past the most ranges it can hold, and the number `max_ranges` states that ceiling. This limit applies to the list itself, whereas `max_changes` applies to each request.